`APIResponse` is what `.with_raw_response` yields on a sync client in the `anthropic` Python SDK 1.x, and async clients get its counterpart, `AsyncAPIResponse`. In 0.x both kinds of client returned `LegacyAPIResponse`. Any import or annotation that names `anthropic._legacy_response.LegacyAPIResponse` is updated to the class that matches the client in use, either `anthropic.APIResponse` or `anthropic.AsyncAPIResponse`.

```python
# 0.x
from anthropic._legacy_response import LegacyAPIResponse

# 1.x
from anthropic import APIResponse, AsyncAPIResponse
```